The k12-lesson-differentiation skill, in Anthropic's anthropics/k12-teacher-skills repository, gives Claude two instructions for failures when rendering Word documents. If the render script errors, Claude fixes `differentiation.json`, since the cause is almost always malformed JSON, and reruns the command:

```bash
bash scripts/render_all.sh differentiation.json "$OUTPUT_DIR"
```

If file generation fails entirely, Claude is to say so clearly and is not to fall back silently to a chat-only delivery.